**Reply to a forum post: "Will my model dropdown invalidate thinking signatures?"**

> Our chat app lets users pick a Claude model at any point. We replay `thinking` blocks with their signatures, and we ship on the Claude API and Amazon Bedrock. If a user picks another model, does that count as tampering with the history?

It doesn't. The test you have in mind is the prefix check, which confirms that the conversation before a replayed `thinking` block is unchanged. The request's `model` field sits outside the conversation record, so a new value there is not an edit. A model switch alone never fails the prefix check.

The model still matters, through a different route. A block's `signature` records the model that produced it, together with the conversation record and the previous thinking block. The API uses a separate model check to decide whether the newly selected model reads blocks from that producer.

What your users can lose, as of 2026-09-03, is the use of earlier reasoning, and the direction of the change decides it. The request itself succeeds. Moving from Claude Opus 5 to Claude Fable 5.1 keeps the older blocks in use. Moving from Claude Fable 5.1 to Claude Opus 5 leaves the Claude Fable 5.1 blocks out of that call. Your `messages` array is never edited, so keep sending the full history and those blocks are read again when the user returns to Claude Fable 5.1.

On Amazon Bedrock, model switches work the same way. A model that reads another's blocks reads them on every platform offering both models, and that includes Microsoft Foundry if you add it later. The account rules for preserved thinking still apply.